A customer complained that a support agent gave a strange answer, and Mei, the engineer on call, opened a shell in the still-running container to find the record of that conversation. The app's own folder held nothing that looked like one.

The Claude Agent SDK keeps session transcripts, one file per session subprocess, outside the working directory. By default they are stored in `~/.claude/projects/`. One variable changes the location: if `CLAUDE_CONFIG_DIR` is set, transcripts go to the `projects/` directory under that path instead.

Mei should first check whether the container sets `CLAUDE_CONFIG_DIR`, then look in the matching place. She should also copy what she needs promptly. Both locations are on the container's filesystem by default, and the files do not survive a restart, a scale-down, or a move to a different node.